**Typed state from storage to component in the email agent demo**

A React component that renders stored data needs to know the shape of that data. The design proposed for the email agent demo in the `anthropics/claude-agent-sdk-demos` repository handles this with TypeScript generics: a component receives its `state` as type `T`, and the `uiState.get<T>` and `uiState.set<T>` methods are generic too. TypeScript coverage across the whole state and component system is what the UI State and Components Specification lists under type safety.

```typescript
interface ComponentProps<T = unknown> {
  state: T;
  onAction: (actionId: string, params: Record<string, unknown>) => void;
}
```